**The Windows message loop and the Zoom Meeting SDK**

The Windows message loop, which retrieves queued Windows messages and dispatches them, is required in any application that uses the Zoom Meeting SDK for Windows, according to the partner-built Zoom plugin's Windows Meeting SDK skill. The skill's reason is that the SDK relies on Windows COM/messaging for its asynchronous callbacks. If the program never calls `PeekMessage()`, the SDK still queues messages, but nothing retrieves or dispatches them, and the callbacks never execute.

```cpp
PeekMessage(&msg, NULL, 0, 0, PM_REMOVE)
```